**Decision guide: choosing tool permissions for Titan MCP**

Titan MCP, the integration behind the Titan Email plugin in the Claude marketplace, gives Claude a set of named tools for working with a Titan business email account. In Claude's connector settings, the user can set each tool to one of three levels: Always allow, Needs approval, or Blocked. Three questions help with that choice.

**Does the action reach other people?** The Titan Email listing warns that sending email and creating events notify other people, and it tells users to review these actions before approving them. The calendar tools are `getCalendarList`, `getBusySlots` and `insertEvent`. Since creating a calendar event comes with invites, `insertEvent` is the one of the three to weigh against that warning, and Needs approval fits the listing's advice to review first.

**Does the action change the account?** Besides sending and replying to email and creating events, Claude can create and complete tasks, create folders and labels, set up mail filter rules, and apply labels to messages. The tools for folders, labels and rules include `createFolder`, `createLabel`, `createRule`, `getRules` and `getRecurringRules`. Because settings apply per tool, a user can treat `createRule` differently from `getRules`.

**Is the tool wanted at all?** A user who has no use for one, perhaps the contacts tool `lookupContacts`, can set it to Blocked. Another listed tool, `getCurrentTime`, gets its own setting in the same way.

Sign-in is a separate matter from these levels. Titan MCP uses OAuth 2.0, and the listing states that Claude never receives the user's Titan password.